**Our laptops don't talk to Amazon Bedrock directly, and nobody sees `/resume` in Claude Desktop SSH sessions. Does that mean our old sessions on the server are out of reach?**

You can still reach them from the host. In an SSH remote session, `/resume` depends on the device that runs Claude Desktop sending its requests straight to Amazon Bedrock, so it's missing from the slash menu on devices that don't. Users on those devices can open a terminal on the host and run:

```bash
claude --resume
```

If a device does send requests straight to Amazon Bedrock and `/resume` is still missing, check that it has the Claude Desktop version that `/resume` requires.